**Will our instruction files be tied to one tool?**

Mei leads a platform team whose engineers use several AI tools. Before she has people write reusable instruction packages for Claude Code, she asks whether the format is proprietary.

Claude Code skills, which are `SKILL.md` files of instructions, follow the Agent Skills open standard, published at agentskills.io. That standard works across multiple AI tools, so the format is not unique to Claude Code.

There is one distinction for Mei's team to keep in mind. Claude Code extends the standard with additional features, such as invocation control, subagent execution and dynamic context injection. Some frontmatter fields, the settings at the top of a skill file, belong to the standard and others are Claude Code extensions, which matters when a skill is meant for use outside Claude Code.